The Remove a Telemetry Destination Workspace endpoint of the Claude API takes a single workspace off the workspace list of a telemetry destination. Its method and path are:

```
DELETE /v1/organizations/telemetry_destinations/{destination_id}/workspaces/{workspace_id}
```

The workspace list is the setting that decides which workspaces' spans reach the destination, working as either an `include` list or an `exclude` list. Each call removes exactly one entry, the workspace named in the last path segment. A destination whose `workspaces.type` is `all` has no list, and the call returns 400 for it.